When an agent's turn in Claude Managed Agents (beta) fails, either because every retry was used up or because the error was never retryable (a billing failure is one example), the session goes idle. A workflow run, the background execution of a program the agent wrote to coordinate many agents, may well be in progress at that moment. Both kinds of failure surface under one stop reason, `retries_exhausted`.